An online coding school generates small fixes for thousands of student exercises a day. When it last compared settings on an older model, the team ruled out the lowest thinking level for code, and the rule has stayed in its config ever since.

That rule deserves a retest on Claude Fable 5.2. On coding evaluations, Claude Fable 5.2 performs better at `low` effort than past models did. In Anthropic's testing, its score at `low` came close to what Claude Fable 5.1 reached at higher effort. Exercise fixes are well-specified and high-volume, two kinds of work that `low` suits. The school should run its own evals at `low` and compare them with `high`, the Claude API default. If the fixer works as a multistep agent, it should also get system prompt text about finishing the whole task, because Claude Fable 5.2 is more likely to stop early at lower effort.